**Payment Run reference (ap-processor skill)**

Payment Run is a reference file of the ap-processor skill in Anthropic's Small Business plugin. It lives in the GitHub repository anthropics/knowledge-work-plugins at `small-business/skills/ap-processor/reference/payment_run.md`. The file summarizes its own scope in one line: "Proposing what to pay, and the gate in front of it." It describes how the skill proposes which vendor bills a business owner should pay, and it sets out the approval question that the owner must answer before any payment goes ahead.